Project files in Claude are processed by text extraction only. When a file is uploaded to a project, its text is what Claude pulls out of it. The one exception to this rule is multimodal PDFs, which are not restricted to text extraction. For every other kind of project file, the content type Claude works with is extracted text.